**Error information and environment details for Claude Code**

"Share comprehensive error information" and "Document the complete environment" are two debugging practices for Claude Code in Anthropic's agentic coding guide. The first replaces "it crashed" with the full error message, the stack trace and the specific action that triggered it, pasted in from terminal output, browser console errors or IDE error panels. The second means stating the operating system, language versions, framework details and relevant dependencies. Both help close the context gap, the guide's name for the problem of vague reports that give the AI nothing to work with.